A makerspace shares its tool-lending assistant's infrastructure code with two other makerspaces, each with its own Claude organization. At present every group edits a hard-coded ID in its copy, and the copies keep drifting apart.

On the Claude API, the Anthropic Terraform provider (`anthropics/anthropic`, in beta) requires `organization_id`, and the provider block is the only place that sets it. A declared Terraform input variable lets the file stay identical for all three groups:

```hcl
variable "organization_id" {
  type = string
}

provider "anthropic" {
  organization_id = var.organization_id
}
```

Each group then exports `TF_VAR_organization_id` with its own organization's UUID before running Terraform. The environment variable fills the declared variable, and the block passes the value to the provider. The UUID appears on the Claude Console's Organization settings page.